Readers scanning round-by-round eval results for a Claude-powered app should notice real movement first. If every shift were marked, changes no larger than noise would compete for attention with the ones that count. So movements that clear noise are flagged, while the rest are either shown in grey or left out. `/claude-api hillclimb` applies this treatment to the per-round table in its final report.